**`BetaSpendLimitIncreaseRequestStatus`**

`BetaSpendLimitIncreaseRequestStatus` is the status type for a spend limit increase request in the Claude API's beta organization resource. It has exactly three possible values: `"approved"`, `"denied"` and `"pending"`. The resource's approve and deny endpoints both act on requests that are pending.

```
BetaSpendLimitIncreaseRequestStatus = "approved" or "denied" or "pending"
```